**Commands that must be typed by hand in Claude Code**

Some Claude Code commands start only when you enter them personally, which is one of the Remote Control limitations. If a command didn't run for this reason, enter it on your own in the Claude mobile app or in the terminal. You can recognize the case by wording that includes `didn’t start. To run it, type it yourself`, or, for the `/subtask` command, by `/subtask only runs when you type it yourself in this session`.